**The favorite shortcut is missing from the report**

A law firm's knowledge team is building a tool that flags little-used skills for retirement. It flags the contract-summary skill, which paralegals say they launch daily in Cowork by typing its name after a slash. The firm's Claude Enterprise organization uses customer-managed encryption keys.

For organizations with those keys, the Claude Enterprise Analytics API does not count a skill use that a user starts in Claude Code or Cowork with a slash command, such as `/skill-name`. The gap affects skill usage, and it affects Cowork skill counts in user activity. Skills that Claude invokes without a slash command are still counted.

A skill that people mostly launch by typing can therefore look unused. These counts can be zero or lower than actual use, so the firm should not rely on them to measure Claude Code or Cowork use or to pick skills for retirement.